An employee who uses Claude at home and at work may open the approval page while the personal account is active. The page names the account in use, and the employee can switch to the work account from there. Nothing the app sends makes that choice in advance. For Linked billing, the Claude API beta that bills app usage to a customer's Claude organization, this includes the OpenID Connect parameters `prompt=select_account` and `login_hint`, which don't change the account.